A clinic group's systems administrator is preparing for developers to run Claude Code in the cloud. The group is on Claude Enterprise, handles protected health information, and has a Business Associate Agreement with Anthropic. On the **Organization settings > Data and privacy** page, an Owner sees a button that says only **Apply HIPAA configuration**, and the two assume one click will unlock cloud work.

It won't. Cloud sessions need the unified HIPAA configuration, and a button with only that wording means the unified configuration isn't applied and that clicking doesn't apply it. They should contact the group's Anthropic account team, or Anthropic Support (support.claude.com) if there is none. The same contacts can confirm the status when the page shows none of the expected items: this button, a **Unified HIPAA configuration** row with a check mark and no button, or a row ending in "HIPAA configuration" with an **Apply** button.